Anthropic's July 16, 2026 guide to code migrations with Claude Code says a migration still needs a justifiable business case. Million-line migrations no longer cost $3 to $4 million in engineering resources over a four-year project, it says, but they still cost tens to hundreds of thousands of dollars or more. The case no longer has to be existential: a year of memory-bug patches in the changelog, or one chronic bottleneck, can now justify the work.